The final response is the fourth and last step of Claude tool use, the flow in which a developer's server supplies Claude with outside information. By this point Claude has asked for specific data and the server has fetched and returned it. Claude now uses that external data to provide a complete, informed answer to the original question. In the weather example used for Claude with Amazon Bedrock, it combines the user's question with fresh weather data to produce an accurate, current reply.